# A Tour of the Working Chronology File

Unless a statement-of-facts or witness-specific variant is requested, the `/chronology` skill in the litigation-legal plugin (Anthropic's claude-for-legal repository) produces a working chronology. This is counsel's complete, tagged and annotated reference, saved at `~/.claude/plugins/config/claude-for-legal/litigation-legal/matters/[slug]/chronology.md`.

**Header.** These fields describe the build. The emoji are the significance tags: 🔴 Key, 🟡 Relevant and ⚪ Background.

```markdown
**Matter:** [slug]
**Mode:** matter | documents
**Built:** [YYYY-MM-DD]
**Sources:** [N] documents across [source types]
**Entries:** [N] ([N] 🔴 / [N] 🟡 / [N] ⚪)
**Pivot fact:** [one sentence]
**Privilege posture:** A-cleared | B-mixed | C-aborted
**Flagged entries:** [N] 🔒 *(only present when posture == B-mixed)*
```

**Timeline.** A table follows with columns for Date, Event, Tag, 🔒 (the privilege flag) and Sources, the last given as file paths or Bates numbers.

**Key events.** Only 🔴 entries appear here, each with a "Theory tie" line explaining why it matters.

**Gaps.** Three lists record what the timeline lacks: date ranges with no events, events expected to be documented but missing, and unreadable sources that were declared in CLAUDE.md but could not be accessed in that run.

**Marker discipline.** A legend explains four markers. `[VERIFY: ...]` means a factual assertion such as a date, attendees or content is not yet confirmed against the underlying document. `[UNCERTAIN: ...]` attaches to a legal characterization. `[CITE NEEDED: ...]` signals a missing Bates, exhibit or deposition page:line citation. `[SME VERIFY: ...]` asks for counsel's judgment on privilege status or a borderline significance call.

**Version.** The file closes with a record of the current build and the superseded one.